# Design note: prompts for a research and extraction agent on Claude Sonnet 5

**Context.** The agent searches the web for product details, extracts fields into structured records, and reports progress to the person who launched it. It is moving from Claude Sonnet 4.6 to Claude Sonnet 5.

**Expected tool behavior.** Compared with Claude Sonnet 4.6, Claude Sonnet 5 is more agentic by default. We expect it to turn to tools and to run self-verification loops, in which it checks its own work, more readily. If testing shows too few searches, we will revise the prompt to say explicitly when and how to use each tool, with a clear account of why and how the web search tool should be used.

**Extraction instructions.** Claude Sonnet 5 takes prompts literally and explicitly, and this is most pronounced at lower levels of the effort parameter, which trades intelligence against token spend. An instruction about one item is not silently carried over to another, and unstated requests are not inferred. The benefit is precision. The model generally performs better in API use cases with carefully tuned prompts, structured extraction, and pipelines that need predictable behavior, which describes this agent. Our prompt therefore names every field that a rule covers.

**Progress updates.** When the length or contents of Claude Sonnet 5's user-facing updates don't suit a use case, the fix is to describe them in the prompt and supply examples. Our status panel is small, so we will use:

```text
Keep each progress update to one sentence that says what you
finished and what comes next. Example: "Extracted pricing fields;
now searching for release dates."
```